**Collecting the message from an asynchronous Claude stream in Java**

To print text from an async Claude API stream and obtain a `Message` afterward, record each event in the callback that handles it. With the Anthropic Java SDK, that callback is the lambda given to `subscribe()`. Wait for the end with `onCompleteFuture().join()` before asking for the result. The recorder is a `MessageAccumulator`, whose `accumulate(event)` call opens the lambda and whose `message()` call closes the example. The request is a `MessageCreateParams` named `createParams`.

```java
AnthropicClient client = AnthropicOkHttpClient.fromEnv();
MessageAccumulator accumulator = MessageAccumulator.create();

client.async().messages()
    .createStreaming(createParams)
    .subscribe(event -> accumulator.accumulate(event).contentBlockDelta().stream()
        .flatMap(deltaEvent -> deltaEvent.delta().text().stream())
        .forEach(textDelta -> System.out.print(textDelta.text())))
    .onCompleteFuture()
    .join();

Message message = accumulator.message();
```